The difficulty headroom check in Claude Platform's eval health checklist looks at the bottom of the score range as well as the top. It applies when results for an evaluation suite (an eval) already exist and their spread can be examined. If everything scores about 0%, the likelier explanation is a bug in the cases or in the grader, the component that decides pass or fail. A task that is truly impossible is the less common cause.